**MCP resources**

Resources are a server primitive in the Model Context Protocol (MCP), meaning one of the core things that an MCP server can expose to clients. A resource is a data source that provides contextual information to an AI application. File contents, database records and API responses are typical examples. An MCP client retrieves a resource with the `resources/read` method.